`run-kane-tests` is a skill included in the Kane CLI Agent Tests plugin on the Claude marketplace. Its description says to use it only when the user asks to run, execute, verify or check end-to-end tests, agent tests or the criteria in `tests/kane/`. Tests written in the repository's own framework are run with the repository's own runner.